Questions about what a business owes and what it has ordered fall under bills, payables and purchasing. Claude's Xero plugin lists a tool for each of these subjects: bills have `get_bills`, repeating bills have `get_repeating_bills`, aged payables have `get_aged_payables`, and purchase orders have `get_purchase_orders`. The plugin, which is offered in the Claude marketplace, gives access to Xero financials from any Claude conversation.